The software development lifecycle (SDLC), as Anthropic's AI-native SDLC playbook defines it, is the process that takes software from idea to production. Most organizations run some version of six stages: planning, design, building, testing, deploying and maintaining. Traditionally each stage is a discrete phase with its own owner. Product managers write requirements, technical architects turn them into designs, engineers build the designs, QA teams at regulated enterprises verify the software, release teams ship it, and operations monitors what is running. Documents, tickets and sign-offs carry the work between phases.